Two errors turn up while testing a moving company's Claude chatbot: it gave the wrong office hours once, and once it failed to produce a price estimate for a customer who was plainly ready for one. The developer wonders whether two slips in a hundred chats are tolerable.

By the suggested benchmarks they are not, because both fall under metrics with a 100 percent target. Response accuracy is the correctness of general company and product information given to the user, judged against the information Claude was provided in context. The office hours error counts against it. Content generation effectiveness measures how well Claude determines when to generate informational content, such as a quote, and how relevant and accurate that content is. The missed estimate counts there. Quote accuracy is held to 100 percent because the information is vital for a successful customer interaction.